Before opening a tutoring center, a former teacher wants to compare possible sites. He cares about which schools are close, which roads pass by, what businesses are already there, and how the land is zoned. He wonders whether one research tool can draw on all of these at once.

MAIA, the geospatial research engine in the Claude marketplace, lists these kinds of data among what it can use. Its data can include parcels, owners, zoning, buildings, contacts, businesses and points of interest, schools, roads and land use. Schools, roads, businesses and zoning, the four things he cares about, all appear on that list. Beyond that, MAIA's agent can find and add suitable public map layers to a project. He asks his question in plain language about U.S. locations, and the answer comes back as a project with a map and a table.